**Q: Isn't Claude Code limited to about 20 subagents running at the same time? That's the number I remember.**

That figure is from older releases. Before v2.1.349, the default could be as low as 20. The default on your machine is now 64 subagents running at once in one session, or 32 if the machine has 4 GB of memory or less. Once that many are running, the Agent tool, which Claude uses to spawn subagents, refuses to start another.

To pick your own limit, set `CLAUDE_CODE_MAX_CONCURRENT_SUBAGENTS`, available in Claude Code v2.1.217 or later:

```bash
export CLAUDE_CODE_MAX_CONCURRENT_SUBAGENTS=16
claude
```

Write a positive whole number in plain digits. Claude Code ignores any other value.